The `client.beta.memory_stores.memories.*` methods in the Claude API Python SDK, among them `list`, `retrieve`, `create` and `update`, give a developer direct, host-side control over the memories in a Managed Agents memory store. A memory store (public beta) is a workspace-scoped collection of small text documents that persists across agent sessions, and each memory is one such document. These methods suit three kinds of work: review workflows, correcting bad memories, and seeding a store out-of-band.